**How big a Claude Code mod's pane gets**

A third of the space is the height that a Claude Code mod asks for by default when its pane sits above the prompt, and a different height is requested through the `rows` field of `$.ui.open`. Beside the transcript, a pane takes no more than 45% of the terminal's width, and the field that requests a width there is `columns`. After the user resizes a pane in that spot, their width wins. Neither request has an effect in the VS Code extension, which chooses pane dimensions on its own.

```javascript
await $.ui.open({ id: 'hello-tabs', title: 'Hello tabs', rows: 8, columns: 50 })
```